The Ruby version of the Model Context Protocol (MCP) tutorial "Build an MCP client" produces an LLM-powered chatbot client that connects to MCP servers. It has three prerequisites. The computer can run macOS, Windows or Linux. Ruby must be version 3.2.0 or higher, a minimum set by the Anthropic Ruby SDK that the client uses to call Claude. An Anthropic API key is also needed.